**Three families of editable targets**

The iteration scope in `/claude-api hillclimb` draws on three families of changes to a Claude app. Prompt-side changes touch the system prompt, a specific skill or instruction file the agent reads, or tool descriptions. Configuration changes cover model choice and API parameters such as `effort`, `thinking` and `max_tokens`. Code changes reach the agent loop or harness itself. The user settles the scope before the first round and may answer "all of the above". That recorded answer defines what is edited in each round against the eval.